"Covered Model" is the category on Claude Platform for models, Claude Opus 5.6 among them, that need 30-day data retention. The exception is an organization that qualifies to use them with zero data retention. The category matters in the beta advisor tool, where an executor model does the task and an advisor model supplies guidance: putting a Covered Model in the advisor role triggers the same requirement. A request from an organization or workspace that falls short of it fails.